Nadia maintains a contract-drafting tool for a chain of wedding venues. Each Claude model her code can call has a row in a spreadsheet with its limits typed in by hand, and a script copies those numbers into the app at deploy time. Twice now someone has added a model and forgotten the row.

Claude Platform offers the Models API for this job: it lets code query a model's limits and capabilities programmatically. Nadia's app can ask the API while it runs, so the spreadsheet and the copy script stop being the place where those values live. When she adds Claude Sonnet 5.6 (`claude-sonnet-5-6`), the app looks up what that model supports instead of waiting for a person to transcribe it.

Her starting point is the Models API's list endpoint, documented at https://platform.claude.com/docs/en/api/models/list.